**Our app runs Claude on several clouds, and I'd like to know which models have safety refusals everywhere. Is there a common set?**

Yes, four models: Claude Opus 5.5, Claude Opus 5, Claude Sonnet 5.5 and Claude Haiku 5.5. Each has classifier refusals, meaning a safety check declines the request and the response ends with `stop_reason` set to `refusal`, in the Messages API on all of these platforms:

- Amazon Bedrock and Amazon Bedrock (bedrock-runtime)
- Claude Platform on AWS
- Claude Models on Google Cloud, both Anthropic managed and Google managed
- Microsoft Foundry, both hosted on Anthropic and hosted on Azure

Other models miss at least one list. Claude Sonnet 5.6, for instance, is listed for Amazon Bedrock (bedrock-runtime) but not for Amazon Bedrock.